**Q: I assumed our Claude organization data export would be a full backup of a departed teammate's artifacts. Can I file it away and go ahead with deleting his account?**

That assumption will cost you the artifacts. In a Claude Team or Enterprise organization data export, a removed user's artifacts appear as links, and the export holds no copies of them. Once his account is deleted, those links stop working, so the archived file would point to nothing.

Check the links while the account still exists. Even then, you may not be able to open the artifacts he kept private. Ask Anthropic Support for the deletion only after you've reviewed what you need, because deleting a user's account and data is permanent and can't be undone.